The Polar Analytics plugin for Claude, which connects a commerce brand's data to Claude, provides 11 tools. In the order of its Claude marketplace listing, they are:

- `get_context`
- `list_dashboards`
- `get_dashboard_details`
- `list_dimensions`
- `get_dimension_values`
- `get_view_details`
- `get_metrics`
- `get_custom_dimension_details`
- `generate_report`
- `generate_app_report_link`
- `rate_report`